**Looking up one certificate on an MCP tunnel**

Priyanka administers her company's Claude organization and has inherited a handover note with two IDs on it, one for a tunnel and one for a certificate. She wants to see the record behind that certificate and nothing else.

The Claude Admin API has a beta endpoint for this, Get Tunnel Certificate. It retrieves a single certificate registered on an MCP tunnel by ID, using `GET /v1/organizations/tunnels/{tunnel_id}/certificates/{certificate_id}`.

The endpoint is deprecated and will be removed after a migration window. If the scripts Priyanka inherited already call it, they continue to work during that window with the `mcp-tunnels-2026-05-19` beta header and the `org:manage_tunnels` scope. Anything new that she builds should use `/v1/tunnels` on the Claude API, which supersedes it, with the `anthropic-beta: mcp-tunnels-2026-06-22` header and a WIF token carrying the `workspace:manage_tunnels` scope.